**My gateway URL in `~/.claude/settings.json` stopped working after IT enrolled my laptop**

*I had `forceLoginMethod` and `forceLoginGatewayUrl` in my user settings, and `/login` opened our Claude apps gateway just fine. Since IT started managing the machine, Claude Code acts like they aren't there. Is that a bug?*

This is intended behavior. Naming a gateway in user settings, available in Claude Code v2.1.295 or later, is meant for machines with no managed settings. Claude Code ignores a gateway named there once an administrator's settings reach the machine by any of these routes:

- a managed settings file
- a macOS plist or Windows HKLM policy
- a policy helper

On a managed machine, ask your administrator to put both login keys in the managed settings they deploy.